**Every hook output takes `additionalContext`, doesn't it? I was going to return just that from my PermissionRequest hook.**

`PermissionRequest` does not take it. In the Python Agent SDK, the event-specific output for that hook, returned under `hookSpecificOutput`, has the type `PermissionRequestHookSpecificOutput`, and it defines exactly two fields:

```python
class PermissionRequestHookSpecificOutput(TypedDict):
    hookEventName: Literal["PermissionRequest"]
    decision: dict[str, Any]
```

There is no `additionalContext` field, and `decision` is required whenever you return this type. Note that this `decision` is a `dict[str, Any]`. It is separate from the optional top-level `decision` on `SyncHookJSONOutput`, the synchronous hook output type, whose only allowed value is the string `"block"`.